"The misconfigured box will just sit idle," reasons an administrator at a photo-printing service, whose Claude Enterprise MCP tunnel runs on several Docker Compose hosts with a server certificate that the company supplies itself.

It won't. An added host with a wrong domain or ID in `.env` still takes calls, and it fails them. With your own server certificate, setup doesn't run, so after checking the certificate against the correct domain (and renewing it if a check fails), handle the hosts directly. Correct `.env` on every added host with a wrong value. If the ID is new, also store a connect token there. Then apply the change on each host whose `.env` or token changed, one host at a time.

These steps cover research preview tunnels only on release 3.0.0 or later.